Defining success criteria is a planning step that comes before any building of a Claude customer support chatbot. The developer works with the support team to agree on measurable benchmarks and goals and to write detailed evaluations around them. The criteria cover two areas. Task criteria, such as query comprehension accuracy, topic adherence and escalation efficiency, show how well Claude carries out the jobs defined for it. Business criteria, such as deflection rate and customer satisfaction score, show the impact of putting Claude into the support process.